A caterer stares at a supplier's invoice for serving trays. She ordered them six weeks ago by email and can't remember whether she agreed to this price or this quantity. The `restock` skill in Anthropic's Small Business plugin exists to close that gap, which it calls "small and expensive": the reorder gets figured out, the purchase order gets drafted, the email gets sent, and nothing is recorded anywhere, so when the bill lands nobody can tell whether it is right. The skill handles this by chaining two other skills. `inventory-planner` decides what to buy, and `ap-processor` stages what it will cost. Run through `restock`, her next tray order would end in the books, with a record waiting for the bill to be checked against.